Proper contrast, readability and one visual identity across all slides are requirements placed on Claude once a user has picked a theme for a deck. The work starts with reading the matching file in the `themes/` directory, whose colors and fonts are then to be used consistently through the whole deck. These instructions form the application process of theme-factory, Anthropic's theming skill in the GitHub repository anthropics/skills.